# Annotated script: a shell report for a Claude API response with `fallbacks`

This Bash function takes the JSON body of a Claude Messages API response. It assumes that the request targeted `claude-fable-5-2` and opted in to the beta `fallbacks` parameter, which re-runs a declined request on another model in the same call.

```bash
report() {
  response="$1"

  # A
  stop=$(echo "$response" | jq -r '.stop_reason')

  # B
  echo "$response" | jq -r '.model'

  # C
  echo "$response" | jq -r '.content[] | select(.type == "fallback") | "\(.from.model) declined; \(.to.model) continued"'

  # D
  if [ "$stop" != "refusal" ] && \
     echo "$response" | jq -e '[.usage.iterations[]? | select(.type == "fallback_message")] | length > 0' > /dev/null; then
    echo "fallback model served this turn"
  fi
}
```

**A.** The stop reason comes first because the HTTP status cannot reveal a decline. When safety classifiers on Claude Fable 5.2 turn a request down, the API answers with 200 and sets `stop_reason` to `"refusal"`.

**B.** The top-level `model` value names the model that produced the message. It may be the fallback model and not the one the request asked for.

**C.** This line lists the switch points, the places where one model declined and another continued. Every model that ran and declined during this turn leaves one `fallback` content block. Sticky turns, which come from sticky routing, have no such block, so empty output here does not prove that Fable 5.2 answered.

**D.** An entry of type `fallback_message` in `usage.iterations` is the served-by signal, and it does cover sticky turns. The test on `$stop` is necessary because the fallback model may refuse as well. A final `"refusal"` means that the entire chain of models refused.